**The Code tab and the Mac terminal gain a beta feature**

Two places in Claude Code were named in a December 10 update from Anthropic: the terminal, on Mac, and the Code tab of Claude Desktop, on both Mac and Windows. The Claude changelog entry it amended, dated November 20, 2026 and addressed to Team and Enterprise plans, had originally excluded Claude Code. What now also works in those two places is computer use, in which Claude takes screenshots and operates approved apps.